**`worker.id`: the link between the two research tiers**

`worker.id` is the ID of the low-cost agent in a two-tier research setup on Claude Managed Agents (beta). The Python SDK call that creates the worker on `claude-haiku-5-5` comes first, and the lead on `claude-opus-5-6` then cites that ID in its `multiagent` block. The ID is only a reference: the worker keeps its own `model`, `system` and `tools`, and its tokens are billed at its own model's rates. The sketch below omits `description`, `system` and `tools`.

```python
worker = client.beta.agents.create(name="Web researcher", model="claude-haiku-5-5")

lead = client.beta.agents.create(
    name="Research lead",
    model="claude-opus-5-6",
    multiagent={"type": "multiagent_20261001",
                "subagents": {"type": "enabled", "predefined_agents": [worker.id, {"type": "self"}],
                              "inline_agents": {"type": "disabled"}},
                "workflows": {"type": "enabled", "predefined_agents": [worker.id],
                              "inline_agents": {"type": "disabled"}}},
)
```